**How to create an OAuth app for Sign in with Claude in the Claude Console**

This procedure applies to signing in with Claude, which is in beta. You need the Admin role in a Claude Console organization on the first-party Claude API (`api.anthropic.com`). A claude.ai organization is not the place to create the app.

1. Go to the OAuth apps page in the Console (https://platform.claude.com/customers/oauth-apps) and click **Create**.
2. Fill in four values:
   - **App name:** what users see when they approve a sign-in.
   - **What the app can do:** only **Sign in with Claude for individuals**.
   - **Authentication mode:** your client type, confidential or public.
   - **Redirect URI:** where the browser returns after sign-in, either in your product or on your connector's authorization server.
3. Select the checkbox that accepts the Linked Identity Terms, the terms for signing in with Claude, on behalf of your organization.
4. Finish the form. For a confidential client (one whose back end authenticates the app), click **Continue**, then **Skip for now**, and configure authentication afterward. For a public client (one that sends no credential), click **Create**.
5. Copy the client ID from the new app's page. This value is public.
6. Open the **Appearance** tab, add your homepage, click **Save changes**, and then upload the logo.
7. When your product and your connector return users to different addresses, add the second redirect URI on the **Settings** tab and click **Save changes**.

Treat the production app as permanent. The user identifier, `sub`, differs from app to app for the same person, so running sign-in through two apps can give one person two accounts. Keep sign-in on one production app for as long as the integration exists.